Design system setup for Claude Design takes four steps, carried out by the organization's designers:

1. Ask an Owner to turn on Design systems in Organization settings > Artifacts, if the setting is off.
2. Gather brand assets, such as codebases, slide decks, or other design references.
3. Create the design system from a chat or from Claude Code.
4. Validate that Claude generates designs consistent with the brand.